**`model` in Claude Code hook input**

`model` is a field in the JSON that Claude Code gives to a hook, a handler that runs automatically at a lifecycle event. It is the ID of the model in use, such as `"claude-opus-4-8"` or `"claude-opus-4-6[1m]"`. Inside a subagent, the value is the subagent's model. On Claude Code v2.1.345 or later, the field is present for events such as `PreToolUse`, `PostToolUse`, `PermissionRequest`, `Stop` and `SubagentStop`.

```json
{ "model": "claude-opus-4-8" }
```